`@anthropic-ai/vertex-sdk` is the npm package name of the Anthropic SDK for Google Vertex, a library for TypeScript and JavaScript projects. Its job is to give code convenient access to the Claude API by way of Google Vertex AI. It has a sibling package with a different target: `@anthropic-ai/sdk`, which is the one to pick for the direct Claude API served at api.anthropic.com.